Some breweries on a beer-label copywriter pay Anthropic themselves, and the vendor covers the rest. Looking at a cost response for the first time, the developer sees two money fields and isn't sure which matches the figure in the Claude Console.

On the cost endpoint of the Usage and Cost Analytics API, the fields behave as follows under Linked billing (Claude Platform OAuth, beta):

- `amount` is the request's cost when the vendor pays, measured the same way as **Your spend** on the Console's User profiles page. It is 0 when the brewery pays.
- `list_amount` is the request's list price, whichever party pays.

So `amount` is the field to compare with **Your spend**. To size every brewery's activity on one scale, including those paying their own way, read `list_amount`.